Logs for a home-renovation planner show only successful API calls, yet two bugs keep appearing after long sessions. In some chats Claude seems unaware of the earlier kitchen decisions. In others the requests stay as large as before the conversation was condensed.

Both symptoms fit known mistakes with on-demand compaction, the beta Claude API feature (header `compact-2026-09-04`) that returns a signed `compaction` block to replace earlier messages. Either mistake can go through with no error:

- A later request omits the block. Claude then receives no summary.
- Summarized messages remain after the block. The API passes them to Claude again.

Because an error may never appear, the planner's own code should verify the swap. Each later request needs exactly one `compaction` block at the front of `messages`, followed only by turns that the summary doesn't cover.